**How to hand a risk detection fix to Claude Code**

You don't have to edit a flagged agent by hand. When risk detection flags an agent in Claude Managed Agents, an administrator can apply the fix in either of two ways: click **Open agent** and make the change personally, or pass a prompt to Claude Code. This how-to covers the second way.

1. **Expand the finding and read all three parts.** **What Claude found** tells you what the agent did. **From the transcript** gives you the evidence. **What to do** holds the recommended fix, which is the change you want made.

2. **Decide whether to stop the agent first.** A pause halts all of its running sessions and blocks new ones while you work. It also ends the sandboxes of all its sessions, and a later resume won't restore them.

3. **Read the prompt.** Under **Fix with Claude Code**, click **Show full prompt** to see the text before you send it.

4. **Send the prompt.** Use **Open in** to deliver it to Claude Code.

If, after reading the prompt, you would rather make the edit yourself, **Open agent** is the control for that.

With either route, work remains on the sessions that already exist, since they keep the tools that they started with. Interrupt any that are running, then update each session's tools or archive it. Archiving has no undo and can cost the session its files.